**Why adding a site to a subagent's allow list had no effect**

Putting a new host on a subagent's allow list does not open that host when the session's agent has an allow list that leaves it uncovered. In multiagent sessions of the Claude Managed Agents beta, a subagent with its own `allowed_domains` reaches just the hosts that both lists cover. Using `blocked_domains` does not lift the limit either: the session agent's `allowed_domains` stays in force, with the blocked hosts removed from it. For `web_search` and `web_fetch`, narrowing is the only direction open to agents in the `predefined_agents` list of `subagents`.